**Key on the group name or the group id?**

*I'm storing per-team skill usage in a table and was going to use the group's name as the key since it's easier to read. Any reason not to?*

Use the id. When a Get Skill Usage request (`GET /v1/organizations/analytics/skills`) includes `group_by[]=rbac_group_id`, each row carries `rbac_group_id`, the tagged identifier of the RBAC group in the form `rbac_group_...`, spelled the same way as in the spend-limits API. The display name arrives beside it as `rbac_group_name` when name resolution is available.

That name is null if the group has been deleted or its name could not be resolved, whereas `rbac_group_id` remains the stable key. The endpoint serves Claude Enterprise organizations and requires an API key with the `read:analytics` scope.